Priya runs IT for a game studio where some laptops get Claude Code updates late. A colleague rewrote the plugin policy with friendlier key names, and the older laptops now behave as if those rules weren't there.

The cause is the alias spellings in Claude Code managed settings, the policy that every machine in an organization reads. The marketplace allowlist `strictKnownMarketplaces` can also be written `allowedMarketplaces`. The key that registers plugin marketplaces, `extraKnownMarketplaces`, can also be written `additionalMarketplaces`. Both aliases require Claude Code v2.1.232 or later, and older clients ignore them.

Because a mixed fleet reads Priya's file, she should go back to the canonical names, `strictKnownMarketplaces` and `extraKnownMarketplaces`. When one file sets both spellings of a key, the canonical key's value is the one that applies.